At most one result per tool call, with the server informing the model that the call hasn't finished: that pattern identifies async tools in Claude Managed Agents. The opposite arrangement, in which application code first tells the model a call is still running and delivers its result afterwards, describes the Messages API's async tools. A developer who knows the Messages API version shouldn't carry its procedure into a Managed Agents client, because the two share a name but are separate features.